**Company context in contact-actions**

"Company context" in the Common Room plugin's contact-actions skill means what the user's company sells and who it sells to, its ICP. The skill tells Claude to load it only when a step uses fit, ICP or positioning, and not for plain lookups. The first place to look is `Me.company`, which gives the company's name, domains and a summary. If that is empty, Claude is to look the company up as an Organization, then search the web, and if neither helps, ask the user once per session.